**Reading a request log: the Files API behind a Claude Managed Agents job (REST and TypeScript SDK)**

A developer inherits a service that runs Claude Managed Agents sessions and wants to match its HTTP traffic to SDK calls. The Files API has five operations, and the SDK exposes them under `client.beta.files` as `upload`, `list`, `retrieveMetadata`, `download` and `delete`. The log shows each one once, with `{id}` standing for a file ID:

```
1  POST    /v1/files
2  GET     /v1/files?scope_id=...
3  GET     /v1/files/{id}
4  GET     /v1/files/{id}/content
5  DELETE  /v1/files/{id}
```

**Line 1** is an upload. A file that will be used as a session resource reaches the platform this way, and the SDK form is `client.beta.files.upload({ file })`.

**Line 2** is the List operation, filtered to the files one session wrote to `/mnt/session/outputs/`.

**Line 3** asks about a file without fetching it. A `GET` on the plain file path returns metadata and corresponds to `client.beta.files.retrieveMetadata(id)`.

**Line 4** differs from line 3 by the `/content` suffix, and that suffix is what retrieves the bytes. The service uses it to collect artifacts the agent saved in `/mnt/session/outputs/`. In the SDK the call is `client.beta.files.download(id)`, which returns a `Response`.

**Line 5** has exactly the same path as line 3. Only the HTTP method separates them: `DELETE /v1/files/{id}` removes the file and corresponds to `client.beta.files.delete(id)`.

A log filter that groups requests by path alone would merge lines 3 and 5, counting metadata lookups and deletions together. Grouping by method plus path keeps all five operations distinct.